**Our Claude Enterprise MCP tunnel isn't installed as `mcp-tunnel`. Do the standard change commands still work, and where do I run them?**

They work once you substitute your name. Unless a step says otherwise, the commands for applying a change assume these defaults:

- Helm commands use `values.yaml` and the name `mcp-tunnel`.
- Docker Compose commands run in the install's deployment directory.

For an install with another install name, use that name in place of `mcp-tunnel` in each of that install's steps and commands. The substitution also carries over to related procedures that the change steps send you to, so keep using your own install name there. On Docker Compose, move into the deployment directory before you run anything.